Reading, writing and listing persistent UI state over HTTP each have a route in the design spec for the anthropics/claude-agent-sdk-demos email agent (UI State and Components Specification). To fetch one state, such as `task_board`, a client calls `GET /api/ui-state/:stateId` with the state's ID. To set a state or update an existing one, it calls `PUT /api/ui-state/:stateId` on the same singular path. To see every UI state, it calls the plural path, `GET /api/ui-states`. These routes are specified as a design and are not confirmed as shipped.